**Meeting minutes: classifying our organizations before EFS setup**

*Subject:* The application from Claude Platform for Enterprise Frontier Safeguards (EFS, in beta) and the data retention exemption, which allows supported Covered Models (the models that require data retention) under Legacy zero data retention (Legacy ZDR).

**Item 1: internal organizations.** The analytics organization already has Legacy ZDR, is for internal use and has HIPAA readiness off, so it fits the exemption's limits. The new sandbox organization lacks Legacy ZDR, and the exemption won't turn it on. The group noted that an exemption from this application doesn't cover Cyber Verification Program requests.

**Item 2: the writing assistant.** Outside subscribers prompt the model and get open-ended responses, which makes the product a promptable offering. One attendee suggested removing the prompt box to bring it under the exemption. This was rejected, because any product for outside people counts as **Customer use**, promptable or not.

**Item 3: route for the assistant.** As a company with a promptable offering, we must accept separate terms to use supported Covered Models under Legacy ZDR in it. The Verification Portal offers them after approval, once an organization is set to **Customer use**. Access goes only to eligible customers. The decision is recorded now, ahead of Finish setup, since we can't reverse **Customer use** on our own afterward.

**Item 4: cloud accounts.** Cloud admins will send IDs for the other Claude organizations, AWS accounts and Azure subscriptions that use Claude, and project numbers for Google Cloud projects. Each gets labeled internal use or customer use in advance. The portal can ask at linking time, and correcting the answer can require a support request.